"Couldn’t update this marketplace for over a day" appears, with the reason, under a marketplace on the **Plugins** page of Claude Desktop 19.28495.1 or later after a day of failed checks. For shorter problems, a session allows 5 seconds at most for an answer and 30 seconds overall before starting on its existing copy. A failed check, an unanswered check, or a version that doesn't install pauses requests from new sessions to that marketplace for five minutes. This is how Claude Desktop on 3P handles an unpinned plugin marketplace with a slow server or a failing update.